# Decision Guide: Which Claude Desktop Link Fits the Job

Claude Desktop for macOS, Windows, and Linux can be opened from a web page, a script, or a separate app through `claude://` URLs, which it handles the way a browser handles `https://` addresses. The right link depends on where the person should end up.

| Goal | Link |
| --- | --- |
| Ask something in a fresh chat | `claude://claude.ai/new` |
| Return to an existing chat | `claude://claude.ai/chat/{conversation-id}` |
| Return to an existing project | `claude://claude.ai/project/{project-id}` |
| Start a Claude Code session | `claude://code/new` |
| Start a Claude Cowork session | `claude://cowork/new` |

**A suggested question for a new conversation.** Choose the new-chat link and add the optional `q` parameter. Its text fills the prompt field, ready for the user to review and send.

**A shortcut to earlier work.** Choose the chat or project link. The ID is the UUID at the end of that chat's or project's URL in Claude. With a missing or invalid ID, Claude shows the recent chats or the projects list instead.

**An "Open in Claude Code" button in your own tool.** Choose `claude://code/new`, which opens Claude Code in Claude Desktop with the composer prefilled, as in `claude://code/new?q=Fix%20the%20failing%20test&folder=%2FUsers%2Fme%2Frepo`.

**An "Open in Claude Cowork" button in your own tool.** Choose `claude://cowork/new`, which starts a new Cowork session and can prefill its composer through `q`.

File attachments separate the last two options. The Claude Code link accepts a `file` parameter, an absolute path to a file to attach, but does not currently support it. The Cowork link can attach a file, as shown here:

```
claude://cowork/new?q=Draft%20the%20Q2%20update&folder=%2FUsers%2Fme%2Fdocs&file=%2FUsers%2Fme%2Fdocs%2Fnotes.md
```